A developer has an agent that fills in a booking system by looking at screenshots and clicking. After she moved to `computer_toolset_20260801`, captures from large monitors began to fail, although they had been accepted before.

The handling of oversized screenshots on the Claude API depends on the tool version. With `computer_toolset_20260801` or `browser_toolset_20260801`, a screenshot over the model's image limits is rejected when it is returned as a `tool_result`, the block that carries a tool's output back to Claude. It is not resized. Earlier computer tool versions downscale it like any other image.

The remedy is the same either way. She resizes the screenshot first to fit the model's limits (2576 px and 4784 visual tokens for Claude 4.7 and later models, 1568 px and 1568 tokens otherwise), then scales Claude's click coordinates back to the real screen.